# Test plan: a product-catalog coordinator with fixed workers

**Subject.** A Claude Managed Agents (beta) coordinator of the `multiagent_20261001` type that cleans catalog records. A coordinator delegates to other agents within one session, and each delegate works in a separate thread. Dynamic workflows, which let the agent start a run for work with many pieces, stay on for large imports. The requirement is that only our predefined workers are used.

**Test 1: setup order.** Inspect the deployment script. It passes if the coordinator agent is updated with its `multiagent` configuration before the session is created, and if the session is then created with a reference to that coordinator.

**Test 2: predefined workers only.** Read the coordinator's configuration and confirm three things:

1. `subagents.inline_agents` is `{"type": "disabled"}`.
2. `inline_agents` under `workflows` is `{"type": "disabled"}` as well.
3. `workflows.predefined_agents` lists the workers.

All three are required while workflows are on. A configuration with only the first item fails this test.

**Test 3: an instruction given in conversation.** Tell the coordinator that prices must be rounded to two decimals, then give it a task it will delegate. A worker's thread does not contain the coordinator's conversation history, so the test passes only if the rounding rule appears in the delegated message or in a file the coordinator wrote to disk.

**Test 4: shared files.** Have the coordinator write `rules.txt` and name it in a delegation. The worker should be able to open it, because every thread uses the same filesystem.

**Test 5: tools.** Compare what each worker is asked to do with the tools in that worker's own configuration. Tools are not shared across threads, so a tool attached to the coordinator does not count as available to a worker.